Data under verification is the wrong place to learn which organization you are verifying. For that reason, when checking a child organization's Access Transparency transparency log (beta), the UUID must come from the Claude Console rather than from Compliance API responses. There are two ways to get it: look it up in the parent's list of organizations, or switch to the child through the account menu at the foot of the sidebar and visit `platform.claude.com/settings/organization`. The value is then passed to Anthropic's verifier, `axt-verify`, as `--org`.